**Long sessions that fail and don't recover**

At a logistics company, Claude Desktop conversations work well until they get long, and then requests fail. Omar, who runs the company's LLM gateway, knows that it accepts fewer tokens than the sessions plan for. He also set it to replace provider errors with a generic message.

A Claude Desktop session behind a gateway assumes a context window from the model ID and the model picker entry. When the gateway or the provider accepts less than that assumed window, requests past the limit fail. The session can recover through compaction, which summarizes the conversation and continues from the summary, but it compacts and retries only when the provider's too-long error reaches it unchanged.

Omar should make the gateway forward errors unchanged. He can also set the auto-compact window so that sessions compact earlier.